Mei is a technical writer preparing an internal reference for colleagues who use Claude with a web data connector. She has to spell every function name exactly, and the group with "agent" in the name is the largest. The connector is Nimble, from the Claude marketplace, and nine of its 18 tools are agent tools:

```
nimble_agents_list
nimble_agents_get
nimble_agents_run
nimble_agent_run_async
nimble_agents_status
nimble_agents_generate
nimble_agents_publish
nimble_agents_update_from_agent
nimble_agents_update_session
```

One spelling needs care. Eight names begin with the plural `nimble_agents_`, while `nimble_agent_run_async` uses the singular "agent". Mei's reference also has two names containing "run" and two containing "update" to keep distinct: `nimble_agents_run` and `nimble_agent_run_async`, and `nimble_agents_update_from_agent` and `nimble_agents_update_session`.